**Q: If I hook my Clear Street accounts up to Claude, I assume I can then tell it to buy something or transfer money. Is that how the Clear Street Studio connector works?**

No. According to its listing in the Claude marketplace, the Clear Street Studio connector is read-only. The listing names three things the connector can't do: place orders, move cash or change your accounts. It is meant for asking questions about data in Clear Street, such as holdings, positions, orders, trades and P&L. You can ask Claude to show yesterday's filled orders in an account, for example, but you can't have it submit a new order through this connector.